"The AI-native SDLC playbook," an Anthropic guide by Louis Claxton dated August 21, 2026, includes a sample prompt for its Design stage. A product owner attaches intent.md, the file that records what is wanted, why and under which constraints, and sends Claude the text below. The expected output is spec.md, a combined requirements and design spec for the engineering team.

```
Read the attached intent.md and produce a requirements and design spec for integrating it into our existing codebase. Apply the skills available to you so the plan conforms to our brand guidelines, security policies and UX standards. Document the spec fully as spec.md, ready to hand to the engineering team. Describe clearly any areas of concern, especially where you cannot satisfy contradicting policies.
```